`USER_AGENT_WORD` and `CLIENT_FLAGS` are the two lists by which Claude Code's privacy mod recognises a User-Agent, one of the words that declare who is calling and that lead to a refusal when found with the user's email address. `USER_AGENT_WORD` covers `User-Agent`, `user_agent`, `--user-agent`, `-UserAgent`, a prefix of those flags, and `UA=`. `CLIENT_FLAGS` covers `curl -A`, `wget -U`, and `-User` for PowerShell's web commands and Windows PowerShell's `curl` and `wget` aliases of them. PowerShell's other dashes count too: the en dash, em dash and horizontal bar.